**Design note: one coding assistant, two modes, on Claude Fable 5.1**

Our product offers a live editor mode and a background mode, both on Claude Fable 5.1. This note explains why their system prompts differ.

**Observed behavior.** Without a nudge, Claude Fable 5.1 sometimes ends a turn by describing what comes next ("Next, I'll …") or by seeking permission that the request already gave ("Shall I apply this?"). The user must then answer "go ahead" or "continue."

**Editor mode.** A developer is present, as in pair programming, and those pauses suit human-in-the-loop work. We add nothing for them.

**Background mode.** On complex asynchronous work nobody is there to reply, so we add the recommended system prompt blocks for finishing the task. The autonomy block draws the boundary between acting and stopping:

```text
For reversible actions that follow from the original request, proceed without asking. Stop only for destructive actions or genuine scope changes the user must decide.
```

It includes an exception. A user who is thinking out loud, asking a question, or describing a problem is owed an assessment, and no fix is applied until they request one. A ticket reading "why is this test flaky?" calls for findings.

**Bounding the work.** The second block, headed "# Delivering work", fixes how much gets done:

```text
The user's request — or the plan they approved — sets the scope, and the scope is the deliverable: don't quietly narrow, widen, or swap it.
```

Under it, extras the model spots along the way, such as uncalled-for cleanup, documentation, or a change to a file the task didn't require, are listed as suggestions at the end and not performed. Actions that are destructive, risky, or plainly outside the request still require the user's approval in background mode.